A career-exploration chatbot that Devon maintains is meant for students in their last years of secondary school. It runs on Anthropic's API, and anyone with the link can open it. Teachers tell him that much younger siblings have been playing with it at home.

Age verification is the measure that addresses this. Among the example safety measures in Anthropic's guidelines for organizations serving minors are age verification systems, whose purpose is to ensure that only intended users can access the product. It is one of the organization-specific measures, so Devon's organization is the one to add it and to tailor it to the chatbot's audience of older students. Age verification is one suggestion in a list that is not exhaustive. The list also names content filtering, monitoring and reporting, and guidance for minors, which Devon can consider alongside it.